Putting a label on a letter does not by itself give it settlement-communication protection, which comes from conduct and context, according to Anthropic's claude-for-legal repository. When the intake for a demand letter has flagged that the communication lacks such protection in the forum, Claude is told to leave out offers to compromise, "without prejudice" framing and any wording that might be characterized as a settlement communication. The rule appears among the drafting rules of the litigation-legal plugin's `/demand-draft` skill.